**Renaming a custom `wait` tool that was added mid-conversation**

A custom tool named `wait`, when defined by a `tool_addition` block, replaces the async wait tool in the Claude Messages API. Rename it in every block that defines it and in its earlier calls, or remove the block if Claude never called it. Until then, a later reference to `wait` won't restore the wait tool. If a `tool_removal` block also withdrew the wait tool, add it back. On a message thread, replay the conversation in a new create request. Editing an already-sent `system` message invalidates the prompt cache from there and can fail the prefix check for later thinking blocks.